Can an asynchronous Claude request still connect to MCP servers, consult the advisor or run code? Yes. MCP connectors, advisor, code execution, tool search, web fetch and web search all function in requests submitted to the Message Batches API. Behind them, the batch worker uses the server-side agentic loop shared with the synchronous Messages API. These six capabilities are collectively called server tools, and none of them is excluded from batches.